Chatbase built a comparison tool that let its customers test different AI models side by side. According to Anthropic's case study, which does not specify a Claude model version, the tool revealed Claude's superior conversational abilities. Founder Yasser Elsaid said, "Claude is more conversational and provides more details - it asks questions at the end, trying to see if the problem was solved."